**Cost and runtime of the Claude Cookbook agentic search harness**

The agentic search harness in the Claude Cookbook notebook of June 25, 2026 is a Python loop on the Messages API for reproducing Claude's benchmark scores. Its live cells answer 3 demo questions, which takes roughly 5–10 minutes and a few dollars of API spend. Reproducing a full 900-question benchmark is larger: a few hundred dollars and a couple of hours at moderate concurrency. The notebook itself executes only the demo questions and does not re-run the full benchmark.